Developers with a macOS 27 host can run a complete working Swift program that streams a Claude chat turn into the terminal, and can switch on server-side web search for the turn with `--search`. The program comes with Claude for Foundation Models, the beta package for Apple's Foundation Models framework. In the github.com/anthropics/ClaudeForFoundationModels repository it is the command-line target at `Examples/ClaudeExample`.